**Syracuse University's Claude security log project**

Syracuse University has a project that connects Claude to the university's security infrastructure, according to Anthropic's case study on the school. That infrastructure ingests roughly a terabyte of log data every day. Andrew Joncas, Syracuse's Assistant Vice President of Enterprise Data and AI, summed up the approach this way: "We're just taking all the data, putting AI in front of it, and getting results in minutes."